**How to set up and adjust monitoring in the Regulatory Legal plugin for Claude**

Three components of the Regulatory Legal plugin, listed in the Claude marketplace, determine what a team ends up seeing in its digest. These steps take them in order.

1. **Run cold-start-interview on a fresh install.** This skill does three things: it builds your watchlist, indexes your policy library, and learns your materiality threshold. The threshold is the setting used to filter what gets reported, and its stated purpose is that the monitor "surfaces signal instead of noise."

2. **Check the cadence.** The monitor is reg-change-monitor, a scheduled agent. It takes its schedule from a configuration file, so look there to see how often it runs:

```
~/.claude/plugins/config/claude-for-legal/regulatory-legal/CLAUDE.md
```

3. **Read the digest.** When the agent runs, it checks regulatory feeds and posts a digest that has been filtered by the materiality threshold.

4. **Use customize for single changes.** The customize skill gives guided customization of your regulatory practice profile. It lets you change one thing without going through the whole cold-start interview a second time. Watched regulators, the policy library index and the materiality threshold are among the items that it can adjust.

The threshold links all three components: cold-start-interview learns it, reg-change-monitor filters by it, and customize changes it. If a digest carries more items than the team wants, the threshold can be adjusted through customize while the interview stays as it was.